**Where to learn skill authoring for the Claude Agent SDK**

A developer writing a `SKILL.md` file for a Claude Agent SDK session may need to know which frontmatter fields exist, how a skill takes arguments, how to inject dynamic context, or where skills can be stored. Questions about plugin namespacing and about two skills with the same name come up as well. The authoring guidance written for Claude Code answers these and also holds for SDK sessions. It is collected in the Claude Code skills guide.